Strategic Design is a part of the quality checklist in the Python MCP server guide of Anthropic's mcp-builder skill (anthropics/skills repository), to be confirmed before finalizing an implementation. Its first item reads "Tools enable complete workflows, not just API endpoint wrappers". Its second reads "Tool names reflect natural task subdivisions". Both concern the tools that an MCP server exposes: what they accomplish and what they are called.